An HTTP client library maintained by Aroha keeps connections in a pool. After a blocked request, her next call on the same connection fails, although the refusal said `Connection: keep-alive`. The traffic passes through srt-proxy, the standalone HTTP proxy of Anthropic's Sandbox Runtime, and this is its documented behaviour. After a refusal that the proxy generates itself, it closes the client connection once the response is written, even though that response still carries `Connection: keep-alive`. The signal to watch is the `X-Deny-Reason` header, which names why the proxy refused. A client should not reuse a connection after a response that has it. The connection may stay open after some refusals, such as `tunnel_required` and those of a parent proxy (an upstream proxy set with `--parent-proxy`), but Aroha's pool should discard it regardless.